**The `effort` option of `$.model.fork`**

`effort` is an option that a Claude Code mod can pass to `$.model.fork`. It was added in Claude Code 2.1.318 on November 4, 2026. With it, a quick side job started by the mod can run at `low` effort, whatever effort level the session itself uses. The result of the fork reports the effort that was sent, so the mod can read the value back.